Each tool call awaiting approval in a Claude Managed Agents (beta) session should get one decision, and an unattended application should refuse. With the Python SDK, the stream loop checks every tool-use event for the `"ask"` permission, skips IDs it has recorded in a set, sends the verdict, and records the ID afterward. The verdict comes from the developer's own `approve()`, backed by a person or a rule, and travels as `user.tool_confirmation`.

```python
# confirmed: IDs already confirmed in this session
if event.evaluated_permission == "ask" and event.id not in confirmed:
    client.beta.sessions.events.send(session.id, events=[{
        "type": "user.tool_confirmation",
        "tool_use_id": event.id,
        "result": "allow" if approve(event) else "deny",
    }])
    confirmed.add(event.id)
```